`admin_access` appears inside the `enforcement` object of a Claude Admin API IP allowlist response (beta) when the allowlist is on:

```json
"enforcement": {
  "type": "enabled",
  "admin_access": { "type": "any_address" }
}
```

It shows where the people who manage the allowlist can open the settings page, so checking it before a first write confirms that a way back in exists. With the allowlist off, `enforcement` is simply `{ "type": "disabled" }`.